Projects created, projects used, skills used and shared conversations viewed are also reported for the time a member had Chat and Cowork unified on (Cowork's features within claude.ai chat). List User Activity, the Claude Enterprise analytics endpoint that needs a `read:analytics` API key, reuses the names and definitions from `chat_metrics` for these measures. To read the unified-mode values, look in `chat_cowork_unified_metrics.chat` for `shared_conversations_viewed_count`, `distinct_skills_used_count`, `distinct_projects_used_count` and `distinct_projects_created_count`.